Your request to enable async tools on a recurring agent comes back with status 400 even though the value `{"type": "enabled"}` is well formed. A likely cause in Claude Managed Agents (beta) is that a model used by the agent lacks support for async tools. The same rejection occurs when a scheduled deployment that has them on is pointed at an agent with such a model. Both cases come from the check that the Deployments API performs on the agent's models.